A travel writer is drafting a piece about a remote valley and wants figures about the area that his editor's fact-checking assistant, itself an AI agent, can confirm. He needs each number to carry something checkable. The Emem plugin in the Claude marketplace addresses this, according to its listing. It includes what the listing calls the world fact agent, which a user can ask about any place. Every number is cited by a token, and another agent can check that token offline. In practice, the writer would ask the world fact agent about the valley, cite each figure by its token, and pass those tokens along so that the editor's agent can check them offline.